**Project activity that seems to vanish on certain days**

Amara charts daily chat activity in her research team's claude.ai project. One scientist insists he worked in the project all Wednesday, yet her chart shows nothing for him that day.

Her chart comes from the Claude API's List User Activity endpoint (`GET /v1/organizations/analytics/users`, Claude Enterprise plan, `read:analytics` scope) with a `filter[]=project_id:{id}` entry, and it reads only `chat_metrics`. With a `project_id` filter, the location of the numbers depends on the day. On any day a member sent a chat message in Chat and Cowork unified, all of that member's project activity for the day is counted in `chat_cowork_unified_metrics.chat` instead of `chat_metrics`. The whole day moves, including project activity beyond that one message. Amara's chart needs to read both fields to capture the scientist's work.